**Three ID prefixes in one EKS rule**

The prefixes `fdis_`, `svac_` and `wrkspc_` mark the three resources that a Claude API Workload Identity Federation rule for EKS ties together: a federation issuer, an Anthropic service account and a workspace. The issuer ID goes in `issuer_id` and the workspace ID in `workspace_id`. The service account ID is nested one level down:

```json
"target": { "type": "service_account", "service_account_id": "svac_..." }
```

A `name`, an `oauth_scope` (for example `workspace:developer`) and a `token_lifetime_seconds` (for example 3600) accompany these fields and the rule's `match` block.